**Q: I work in marketing and someone said Anthropic's Product Counsel Plugin can check our copy before it ships. How does it sort the claims it finds?**

The Product Counsel Plugin in Anthropic's claude-for-legal repository has a command for this, `/product-legal:marketing-claims-review [copy]`, where you supply the marketing copy as the argument. It reviews the text using a claims taxonomy, a classification with five types: puffery, factual, comparative, implied and absolute. Claims review before ship is the plugin's primary workflow for marketing teams. What comes back is a draft for attorney review, not a legal conclusion, so a lawyer still verifies and decides.